**Q: We restarted `cma-dispatcher` in `-claim-mode direct`, and one session's handoff keeps failing while its pod is still up. Shouldn't it reload the nonce from the Secret?**

A: It can't. On the direct path, `cma-dispatcher` (anthropics/anthropic-cli) creates each CMA session's Sandbox from the template, and the pod's fetch container reads a per-sandbox nonce (the value the pod presents to prove its identity) from a Secret that the Sandbox owns. The dispatcher reuses an existing Sandbox only while it still holds that nonce. A restarted dispatcher holds no nonces and may not read Secrets back.

So for as long as that Sandbox's pod exists, the handoff fails and the queue redelivers the work item. This is deliberate, because the pod may be running a turn.